The entity-compliance skill in Anthropic's corporate-legal plugin warns against recording a March 1 annual report deadline for a Delaware LLC, which it says has no such filing. It names two risks: spurious "overdue" flags that mask the actual June 1 exposure, or, worse, a user who treats the March 1 corporation rule as universal and misses the June 1 LLC deadline. If the entity table lists a Delaware entity without a type, Claude is told to flag it as `type_unknown` and ask the user to confirm before computing either deadline.